**Giving LlamaIndex a Claude API key in Python**

When LlamaIndex calls Claude in the Claude Cookbook recipe on sub-question queries (SubQuestionQueryEngine, published March 1, 2024), no key appears in the constructor of the `Anthropic` LLM class. The credential comes from the process environment instead, set earlier in the Python notebook. The variable that holds it is named `ANTHROPIC_API_KEY`.

```python
import os
os.environ["ANTHROPIC_API_KEY"] = "YOUR Claude API KEY"

from llama_index.llms.anthropic import Anthropic
llm = Anthropic(model="claude-opus-5-5")
```